June 2026 is the month through which this model's knowledge is most extensive and reliable (its reliable knowledge cutoff), and June 2026 is also its training data cutoff. It produces text only, working from text and image inputs. One synchronous Messages API response can run to 128K tokens, and the context window holds 1M tokens. These are the specifications of Claude Sonnet 5.5.